**An empty activity feed on a multi-instance host**

A deployed Chat SDK × Claude Managed Agents research analyst may show no tool-call activity for a turn while its chat replies arrive normally. This cosmetic gap occurs when the host routes the turn's `/api/chat` request to one instance and `/api/activity` to another. The second instance has nothing to show, because the feed's fan-out works only within a single process, as written in `src/activity.ts`.